Bogdan is reviewing a colleague's launch script before it goes to production. The script, left over from a troubleshooting session, saves tokens to a folder and points the runner at a different API address.

Both options should come out, because these two flags of the Claude Code self-hosted runner (public beta on Team and Enterprise plans) aren't meant for normal operation. `--debug-token-dir <path>`, paired with `SELF_HOSTED_RUNNER_DEBUG_TOKEN_DIR`, writes live tokens to disk so that someone can inspect them. It is for debugging only, must not be used in production, and is unset by default. Bogdan checks the host's environment for the variable as well as the script for the flag.

`--api-url <url>` sets the API base URL and should be overridden only for testing. It has no environment variable, and removing it restores the default, `https://api.anthropic.com`.